**We queue up custom tool calls from a Claude Managed Agents session and work through them in order. If someone interrupts the session while a call is still in our queue, should we go ahead and run it?**

Not if the call has closed. In Claude Managed Agents (beta), your application is the one executing custom tools, and it should skip any call that closed before it got around to running it. An interrupt is one way that happens. For a queue like yours, reading the call's permission outcome in `evaluated_permission` is therefore only part of the check: a call marked `allow` should still be dropped if it closed while it waited. The tool runners in Python SDK 2.16.0, TypeScript SDK 1.16.0, Go SDK 2.17.0 and later take care of this logic.